**Q: Our PHP app builds its schema at runtime from database columns. Where in the Claude call does that array go?**

It sits two wrappers deep. Structured outputs make Claude's reply follow a JSON schema. In the Claude PHP SDK, your associative array goes to `JSONOutputFormat::with(schema: ...)`, that result goes to `OutputConfig::with(format: ...)`, and the whole thing becomes the `outputConfig:` named argument of `$client->messages->create()`.

```php
$schema = [
    'type' => 'object',
    'properties' => ['sku' => ['type' => 'string']],
    'required' => ['sku'],
    'additionalProperties' => false,
];

$message = $client->messages->create(
    maxTokens: 1024,
    messages: [['role' => 'user', 'content' => 'Extract the SKU from this note: "Restock item AB-123."']],
    model: 'claude-opus-5-6',
    outputConfig: OutputConfig::with(format: JSONOutputFormat::with(schema: $schema)),
);
```

Have your generator set `additionalProperties` to `false` on every object it emits. It should also leave out unsupported schema features, because those return a 400 error.